**Close reading: what the `<avoid_excessive_markdown_and_bullet_points>` prompt asks of Claude**

Markdown is the markup behind headings, bold text and bullet lists. For more control over it, a developer can give Claude a detailed prompt wrapped in an `<avoid_excessive_markdown_and_bullet_points>` tag. Three excerpts show how the prompt works.

```text
Use standard paragraph breaks for organization and reserve markdown primarily for
`inline code`, code blocks (...), and simple headings (## and ###). Avoid using
**bold** and *italics*.
```

Here Markdown is narrowed, not banned. Code formatting and two heading levels survive, while emphasis is discouraged.

```text
DO NOT use ordered lists (1. ...) or unordered lists (*) unless: a) you're presenting
truly discrete items where a list format is the best option, or b) the user explicitly
requests a list or ranking
```

Lists keep exactly two openings: separate items that read best as a list, and a direct request from the user.

```text
Instead of listing items with bullets or numbers, incorporate them naturally into
sentences. This guidance applies especially to technical writing.
```

This part names the replacement behavior. The prompt ends by stating its aim, which is readable, flowing text that leads the reader through ideas and does not break information into isolated points.

**Limits.** Depending on the model, this much strictness can suppress structure that the content needs. Claude Fable 5.1 formats sparingly to begin with, so on that model the prompt should be removed or replaced by a shorter formatting rule. Claude Sonnet 5.6 follows formatting instructions very closely, so the rules against lists have to come out when lists are wanted.